Certain connector undercounts in the Claude Enterprise Analytics API have no cutoff date. An organization with customer-managed encryption keys, or under some other data-handling restrictions, can see low values for `unclassified_call_count`, `distinct_user_count`, and `distinct_connectors_used_count`; ask the Anthropic account team whether a restriction is in place. Separately, many Cowork sessions that run in the cloud can be absent from a session count in connector usage. That count is `distinct_session_connector_used_count`, located in `chat_cowork_unified_metrics.sessions` and `cowork_metrics`.